The moment to shrink a large tool result or image is before it is first sent, if the Claude model runs the preserved-thinking check, which compares the conversation as sent to the Claude API. After that point, clearing should go through the server, using context editing or compaction. Going back in the client to replace old results with one-line extracts alters earlier turns, and every thinking block after the change becomes invalid, with no workaround. That after-the-fact collapse is what client-side pruning means.